**Q: Post-deploy checks with Claude Code, triggered from CD. Possible?**

It is. Create a Claude Code cloud scheduled task (formerly called a routine) with an API trigger, and have your CD pipeline call the task's endpoint after each production deploy. The call is an HTTP POST to the task's own endpoint with a bearer token, and the task needs no schedule.

For deploy verification, the task runs smoke checks against the new build, scans error logs for regressions, and posts a go or no-go to the release channel before the deploy window closes. Cloud scheduled tasks in Claude Code are in research preview, so the API surface your pipeline calls may change.